Trusting an agent to recall that one tool must run before another leaves the order of operations to memory. The alternative is for the dependent tool to verify that the earlier result exists and, when it cannot proceed, to send back an actionable message, such as one explaining that no return was created because delivery was 52 days ago and the window is 30 days. Anthropic's single-agent-loop-kit recommends this design when building tools for a folded subagent.